**Who enforces this control? A sorting exercise**

Each safeguard in a self-hosted Claude Managed Agents deployment (beta) is enforced in one of three places: Anthropic's services, the worker process that serves sessions on your infrastructure, or your own configuration. Knowing the place tells you what can bypass it.

**Enforced on Anthropic's side**
- Session and work queue integrity, multitenant isolation and agent-context minimization. Anthropic secures these in every environment.
- The credential check on memory stores. Their endpoints refuse the environment service key (`ANTHROPIC_ENVIRONMENT_KEY`), which is meant for polling the work queue and submitting results. They need the per-session `secret` (`Secret` in C# and Go) that a claimed work item can carry and that the worker uses instead of the key.
- One part of `read_only` access. A write request to such a store made with the session's `secret` is rejected.

**Enforced by the worker**
- The other two parts of `read_only` access. The `write` and `edit` tools decline paths under the store's directory, and nothing in that directory gets uploaded.

None of the three `read_only` checks prevents a local change made another way, for example by a command run through the `bash` tool.

**Enforced only if you configure it**
- A non-root, least-privilege process user, a read-only root filesystem and a trimmed set of Linux capabilities. Tools get whatever permissions your process holds, and Anthropic does not examine the image.
- Egress rules, key storage and rotation, and isolation of untrusted workloads.
- Log retention and the removal of memory store copies left after a worker skips its teardown.